Subagent progress summaries in Claude Code are produced differently on three providers as of version 2.1.327. In terminal sessions on Amazon Bedrock, Google Vertex AI and Microsoft Foundry, the summaries are written from short notes instead of from the whole conversation. According to the changelog, this approach uses far fewer tokens.